**Pause before the first link**

After you finish editing a Linked billing app (beta) in the Claude Console, hold off for a few minutes before sending a customer through linking. Saved settings may not be in effect yet. For example, a pushed authorization request sent just after a scope change can be refused with `invalid_scope`, and you then wait and send it again. The delay is the time that a saved change needs to arrive at the authorization server, `auth.claude.com`.